**Decision guide: model and effort settings for memo work in Claude**

Claude offers two main controls for trading speed against depth: which model answers, and the effort level it works at. Both are changed in the model menu, which sits next to the send button. This guide covers how to use them while preparing an investment memo from financial data connectors, a workflow built on capabilities available to Claude Enterprise customers, where the connectors may require provider subscriptions or licenses.

| Situation | First move | Second move |
|---|---|---|
| Starting the memo | Use your default model | None needed if the memo is good |
| The memo falls short | Raise the effort level | Switch to a more capable model if it still falls short |
| A quick job, such as brainstorming or simple formatting | Lower the effort level | Try a less capable model if you still want faster answers |

In both directions the order is the same: effort is adjusted first, and the model is swapped only when the effort change was not enough.

Higher effort is particularly useful when the memo merges data from several platforms, for instance fundamentals from one provider and competitor figures from another. Raising it gives better synthesis across those platforms and higher-quality document outputs. Turning on thinking serves the same purpose, but that option exists only if your model has a thinking toggle.

As an example, an analyst whose first draft handles the competitor comparison weakly would raise effort and rerun it on the default model. The same analyst, later brainstorming headings, would lower effort for quicker replies.